**Canvas tools in the Slack connector for Claude**

The Slack connector, the Claude marketplace integration that links Claude to Slack, provides three tools for Slack canvases:

- `slack_create_canvas`
- `slack_update_canvas`
- `slack_read_canvas`

Each name pairs a verb with the word "canvas", and the verbs are create, update and read. Creating canvases also appears in the listing's one-line summary of the connector, which reads "Send messages, create canvases, and fetch Slack data".